Plugins that come built into Claude Code have IDs with the suffix `@builtin`. To find out which ones exist, run `claude plugin list` from your shell or open `/plugin` inside a session. Claude Code gives this same advice when you pass an ID with that suffix to `claude plugin details` and it finds no matching plugin:

```text
Plugin "<name>@builtin" not found. To see the built-in plugins, run `claude plugin list`, or /plugin in a session.
```